**Q: We sell online but also run a physical shop, and I figured the Mercado Pago plugin for Claude Code would be limited to web checkout. Is it?**

No, its stated scope is wider. The plugin's listing in the Claude marketplace calls it a "full-product integration toolkit." For online checkout the listing names Pro, Bricks and API, and for in-store payments it names QR and Point. Beyond those two groups, the listing says the Mercado Pago plugin covers subscriptions, marketplace, wallet, money-out, security (3DS and PCI), reporting, SDKs and specialized integrations. Both your web store and your shop fall within the areas it describes.